When content will not fit on a single page, the S&P Global tear-sheet skill in anthropics/financial-services has a rule for what goes first: the lowest-priority parts, cut from the bottom of an ordered list. At the top of that list sit Company Header, Business Description, Valuation Snapshot and Consensus Estimates. One page is the default because analysts conventionally expect a dense single-page sheet, and a second page is added only when the user asks for more room. These length rules apply to the skill's Equity Research Tear Sheet.